**One plugin ignores the default of its marketplace**

A Claude Enterprise admin notices that one plugin is not using the default installation setting of its marketplace. A likely cause is an earlier rollout that gave this plugin its own value for the entire organization, since doing so ends inheritance from the marketplace. To bring the plugin back in line with the default, remove its organization-wide setting. The Plugins API endpoint for removing a setting is `DELETE /v1/organizations/plugins/{plugin_id}/installation_settings/{target}`.